**Q: XML tags or chain of thought in a Claude prompt: do I have to choose one?**

No, they can be used together. The evaluation answers in the Claude Cookbook guide "Retrieval augmented generation" (July 2, 2024, from the Claude 3 era) say that XML tags can be combined with other prompt engineering techniques to create "super-structured, high-performance prompts". They name two pairings. Multishot prompting, where you include examples in the prompt, uses `<examples>` tags. Chain of thought, where Claude reasons before giving its result, uses `<thinking>` and `<answer>` tags. The tags look like this:

```xml
<examples>...</examples>
<thinking>...</thinking>
<answer>...</answer>
```